A research scientist at a diagnostics startup has noticed that patients with a certain condition show high amounts of one protein in their blood. She sends the finding to the startup's counsel, hoping to own the test that follows from it.

Counsel screens it with `/ip-legal:invention-intake`, a skill in the ip-legal plugin of Anthropic's claude-for-legal repository. Its § 101 screen asks whether an invention is an abstract idea, law of nature or natural phenomenon, and it adds two checks for biotech and diagnostic inventions. It flags a claim that recites a natural correlation, in the form "if level of X is above Y, patient has Z". It also flags a claim that recites a naturally occurring substance, such as an isolated gene or natural product, without significant human modification. Her finding, claimed as written, has the shape of the first, so the screen flags it for § 101.